Over a year, the prompt for a real-estate research assistant has grown a long list of bans on wordy habits, with one line added after each complaint. The developer moving it to Claude Fable 5 wonders whether every line must be carried over and extended.

Claude Fable 5 follows instructions well enough that a brief instruction steers most behaviors, so naming each one is unnecessary. For verbosity in particular, a short brevity instruction is as effective as listing every pattern. The developer can replace the list with a brief statement of what is wanted, including text such as:

```text
The way to keep output short is to be selective about what you include (drop details that don't change what the reader would do next), not to compress the writing into fragments, abbreviations, arrow chains like A → B → fails, or jargon.
```